**Q: What files sit inside one first-party plugin folder in claude-for-legal?**

In Anthropic's claude-for-legal repository, the marketplace manifest at `.claude-plugin/marketplace.json` lists each plugin with a single entry. A first-party plugin directory such as `commercial-legal` then contains:

```
.claude-plugin/plugin.json   # name, version, description, author
.mcp.json                    # MCP servers the plugin connects to
CLAUDE.md                    # practice-profile template
README.md                    # per-plugin docs
skills/<name>/SKILL.md       # one skill per directory
agents/<name>.md             # subagent definitions
hooks/hooks.json             # hook config
```

The file `plugin.json` is the plugin's own manifest, separate from the marketplace-wide one. Each skill gets its own directory with a `SKILL.md` in it, and each subagent is defined by a Markdown file under `agents/`. Most plugins ship `hooks/hooks.json` as an empty stub.